A desktop support technician at an oceanography institute had two tickets about the Claude Science desktop app. One asked him to stop the app from reporting usage and errors back to Anthropic. The other asked him to move the app's stored work to a different drive. He searched the organization's admin pages for both and came up empty on the first.

Device configuration is the tool for both tickets. It is applied on the computers that run the app, and it can turn off telemetry, error reports, and feedback. It can also relocate the local data folder, which holds conversation history, project files and artifacts, saved memory, most settings, and stored credentials. Telemetry has no organization setting, which explains his failed search.

The standalone app has since closed: access ended December 16, 2026 (January 8, 2027 for Enterprise).